Knowing which model combinations work with the advisor server tool on the Messages API also answers the question for Claude Managed Agents (beta). There, an agent's primary thread consults an advisor model mid-turn, and the accepted combinations of agent model and advisor model match the ones allowed for the tool. The two surfaces differ in how the advisor is configured and how advice is delivered, yet the valid pairs in Managed Agents mirror the Messages advisor tool's executor-advisor table.